# Order of Operations: What Has to Come First in an Eval Hillclimb

Several decisions in `/claude-api hillclimb`, the workflow that tunes a Claude-powered app against a fixed eval, depend on an earlier measurement or choice.

## Noise floor, then delta

Delta is the improvement below which a round counts as flat when the loop runs until plateau. It cannot be picked sensibly in the abstract. The noise floor, the amount by which scores move without a real change, is measured before the loop starts, and delta goes above it. If scores wobble by about 1.5 points, a delta of 0.5 asks the eval to resolve differences it cannot see, and such a threshold never fires honestly.

## Size of a pass, then number of rounds

The question of how many rounds to run before checking in is posed together with the size of one full pass: N cases times R repetitions per case on the chosen model, and roughly how many minutes that takes. Five rounds is a different commitment at 4 minutes a pass than at 90.

## Scope, then a cost or latency climb

Model choice, `effort`, `max_tokens` and caching tend to be the largest levers for these two goals. Whether each may be changed is settled explicitly before any round runs.

## Caching, then everything else on cost

Where lower cost is the goal itself and not merely a spending ceiling for the loop, the search has a fixed sequence. It opens with caching health and a prompt audit. A staircase walk over model × effort follows, after which the model is frozen and the prompt is climbed on it. A down-left re-probe comes next, and a registered joint confirm closes the search.